Swapping in cheaper workers shrank the invoice for a restaurant point-of-sale vendor's code review, but known bugs began slipping through. The setup uses Claude Managed Agents multiagent orchestration, where an orchestrator delegates parts of the code to subagents, and the subagents had moved from Claude Sonnet 5.5 to Claude Haiku 5.5.

Anthropic's defect-search benchmark shows the same trade. With orchestrators at `high` effort and Claude Haiku 5.5 subagents at default effort, mean F1 (the accuracy score) and cost per run were:

- Claude Opus 5.5: 0.677, $47 USD
- Claude Fable 5.1: 0.687, $88 USD
- Claude Fable 5.2: 0.716, $85 USD

Claude Sonnet 5.5 subagents scored 0.825 to 0.833 under those orchestrators, for $139 USD to $172 USD. A stronger orchestrator recovered little of the gap, so the vendor should return to Claude Sonnet 5.5 subagents if catching defects matters most.